**The feature list says Claude Platform on AWS has both memory stores and self-hosted sandboxes for Claude Managed Agents. So I can combine them in one session, right?**

Each is available, but not together. Claude Managed Agents on Claude Platform on AWS includes agents, environments, sessions, scheduled deployments, credential vaults, memory stores, webhooks, multiagent orchestration and self-hosted sandboxes. A session on a self-hosted environment, however, can't attach a memory store, and a session that includes one is rejected at creation.

If the agent needs a memory store on this platform, run its session on a cloud environment, where stores attach as usual. The combination that you have in mind does work on first-party Claude Managed Agents, which lets sessions on cloud environments and on self-hosted environments attach memory stores.